The latest Claude models are Claude Fable 5.2, Claude Opus 5.6, Claude Sonnet 5.6 and Claude Haiku 5.5. Anthropic advises developers to default to them where possible, even though older models might still be available. Each of the four offers a 1M-token context window and up to 128K output tokens. Base prices per million tokens (MTok) are:

| Model | Input | Output |
| :-- | :-- | :-- |
| Claude Fable 5.2 | $8 | $40 |
| Claude Opus 5.6 | $4 | $20 |
| Claude Sonnet 5.6 | $2 | $10 |
| Claude Haiku 5.5 | From $0.10 | From $0.50 |